**Why do todo tool calls depend on which Claude Code binary the SDK runs?**

*We run the Python Agent SDK with `cli_path` set to our own Claude Code install, and a teammate on the stock setup sees different todo behavior. What decides it?*

The binary decides. The Claude Agent SDK enforces its task-tracking defaults through the Claude Code executable bundled with it. Under the defaults of Claude Code v2.1.268 and later, only Claude Opus 4.7, Claude Sonnet 4.6, Claude Haiku 4.5 and earlier models get tools like `TaskCreate` and `TaskUpdate` automatically; other models emit no `tool_use` blocks for them unless the session opts in. Once `cli_path` in Python, or `pathToClaudeCodeExecutable` in TypeScript, points to a separate install, the session gets whatever tools that install offers, according to its own defaults.